**What text belongs in the rejection notice when my chat app's Claude filter stops a message?**

Tell the user two things: why the message was flagged and how they can rephrase it appropriately. Anthropic's production best practice for Claude content moderation is to give informative, constructive feedback whenever user input is blocked or a response is flagged. Its Python examples do this with `explanation`, a field that the moderation prompt asks Claude to include in its JSON reply when there is a violation. With `assessment` as the parsed JSON:

```python
contains_violation = assessment["violation"]
explanation = assessment.get("explanation") if contains_violation else None

if contains_violation:
    print(f"Explanation: {explanation}")
```

In a chat app, show that text in the notice instead of printing it.